# Field reference for endpoint teams: session files in Claude Desktop on third-party (3P)

| Item | What to expect |
| - | - |
| Location | Under `local-agent-mode-sessions/` in the application-data directory, where the app stores its data |
| Per session | A `local_<uuid>.json` file and a neighboring working directory, for each task or Chat conversation that runs on the device |
| Usual directory name | The UUID's first eight characters: `local_9f8e7d6c-5b4a-4c3d-9e1f-0a1b2c3d4e5f.json` pairs with `9f8e7d6c/` |
| Alternate name | `local_<uuid>/`, used when the short name is already in use and retained by directories from earlier app versions |

**Matching rule.** Collection, backup, and endpoint tools that go by name need both patterns. An eight-character name is not proof of a working directory, since parent directories can look the same. Limit the match to the directory containing the `local_<uuid>.json` files.

**Encryption.** The app applies no encryption to conversations. The same holds for settings and for the locally applied configuration except its API keys, and, on Windows and Linux, for plugin server sign-ins and secret plugin settings entered in **Code**. Full-disk encryption such as BitLocker or FileVault is what protects them at rest.

**A guided setup task that reappears.** From Claude Desktop 20.3155.0 on, a Windows virtual desktop that resets without keeping the user's data can lead the app to ask once more what kind of work the user does. Claude can then restart the guided setup as a new task. No question appears for a temporary Windows profile. None appears either when Windows created the profile folder under a day ago and the desktop is a remote session, runs multi-session Windows, or has a profile tool such as Citrix Profile Management.